# Cowork and Claude Code Compared: Running the Legal Productivity Plugin

The Legal Productivity Plugin is an AI-powered productivity plugin for in-house legal teams, published in Anthropic's anthropics/knowledge-work-plugins repository on GitHub. It runs in two applications, and the setup differs in where the settings file is kept.

| | Cowork | Claude Code |
|---|---|---|
| Relationship to the plugin | The application that the plugin is primarily designed for | An application in which it also works |
| Where `legal.local.md` is saved | Any folder shared with Cowork via the folder picker, where the plugin finds it automatically | The project's `.claude/` directory |

Cowork is Anthropic's agentic desktop application. In either application, `legal.local.md` has the same name and the same job: this local settings file holds the organization's negotiation playbook, its risk tolerances and its standard terms.

For installation, the plugin's README gives one pair of commands, run in this order:

```
claude plugin marketplace add anthropics/knowledge-work-plugins
claude plugin install legal@knowledge-work-plugins
```

The README also supplies one example `legal.local.md` to use as a template. Its outline has three parts:

1. **Contract Review Positions** covers six clause types: limitation of liability, indemnification, IP (intellectual property) ownership, data protection, term and termination, and governing law.
2. **NDA Defaults** sets default terms for non-disclosure agreements.
3. **Response Templates** is the place to configure paths to template files, or to define inline templates, for common inquiries.